**We use SSO through OIDC, so connector logins should carry over when Claude Desktop migrates to the admin console, right?**

The opposite happens. If users sign in with your organization's identity provider (OIDC), every connector they had signed in to asks them again after the move to the Enterprise Admin Console. More generally, the migration doesn't carry over the sign-in to any connector that asks the user to click **Connect**, so users repeat that step even with automatic import on.

There is an alternative for some servers: one that accepts a token in a header can use a **Headers helper script** instead.